**I thought waiting on me was always free in Claude Managed Agents. But my session uses async tools, a tool call sat unanswered, and runtime kept adding up. Bug?**

That's expected behavior. Claude Managed Agents meters runtime by session status, and `running` is the billed status, at $0.08 USD per session-hour. A session that is simply waiting for your next message or a tool confirmation is normally `idle`, which costs no runtime.

Async tools change the picture. While other work continues, the session remains `running`, even though one tool call is waiting for your answer, and runtime accrues through that wait. Look at the session's status to tell whether the meter is on. The $0.08 rate doesn't apply on Amazon Bedrock, where AWS bills sessions.